When an administrator records an attestation for a security control, or later changes, renews or clears it, the Claude Compliance API activity feed shows the event. An attestation that ends automatically, with no administrator acting, falls under the same activity type. To tell which control is involved, read the string field `control`, which holds an identifier such as "oauth_conditional_access". In `GET /v1/compliance/activities`, all of these events have the type `org_security_control_attestation_updated`.